# Mock interview: details of the Anthropic Python SDK

**Interviewer:** Which library carries the Anthropic Python SDK's HTTP requests, and why would a developer care?

**Candidate:** It's `httpx2`, an API-compatible fork of `httpx`. They're separate packages, and that has two consequences. Passing an `httpx` client as `http_client` raises a `TypeError`, and tools that work by patching `httpx` don't see the SDK's requests by default.

**Interviewer:** So how do you mock Claude API calls with `respx` or `pytest-httpx`?

**Candidate:** `httpx2.alias_httpx()` has to run before anything imports `httpx`. It makes `import httpx` resolve to `httpx2` for the whole process. Under `pytest`, I can't put it in `conftest.py`, since the plugins for those two tools import `httpx` earlier. I write my own module:

```python
# alias_first.py
import httpx2

httpx2.alias_httpx()
```

Then I run `python -m pytest -p alias_first` so that it loads first.

**Interviewer:** A colleague builds the SDK's customizable HTTP client, `DefaultHttpxClient`, with a `proxy` and a `transport`. Which takes effect?

**Candidate:** The proxy. With both present, requests go through it and the transport isn't used.

**Interviewer:** A response contains a property that the SDK doesn't document. Is it lost?

**Candidate:** No. Responses are Pydantic models, and the property is available as an extra field. I can read one by attribute, like `response.unknown_prop`, or take the whole set as a dict from `response.model_extra`.

**Interviewer:** Last one. The app moves to Microsoft Foundry. What do you add to the install command?

**Candidate:** Nothing. `from anthropic import AnthropicFoundry` works with the base `anthropic` package. The other five platform clients each list a pip extra for their dependencies, and Foundry is the exception.